Mei, a data engineer, received a personal token for her company's LLM gateway, the proxy that forwards Claude Code's requests to Amazon Bedrock. She exported the token, then deleted the line about skipping authentication because she now had something to authenticate with. The gateway stopped seeing her token.

Both settings belong together. For Amazon Bedrock, Google Cloud's Agent Platform, or Claude Platform on AWS, the gateway's own token goes in `ANTHROPIC_AUTH_TOKEN`, which Claude Code sends as an `Authorization: Bearer` header. A credential in a different scheme or header goes in `ANTHROPIC_CUSTOM_HEADERS` instead.

```bash
export CLAUDE_CODE_SKIP_BEDROCK_AUTH=1
export ANTHROPIC_AUTH_TOKEN=your-gateway-token
```

The provider's skip-auth variable, which stops Claude Code from signing requests with cloud credentials, must stay set in either case. Without it, Claude Code strips any `Authorization` header that `ANTHROPIC_AUTH_TOKEN`, an `apiKeyHelper` (a command that fetches the credential), or `ANTHROPIC_CUSTOM_HEADERS` would add.